# Worked example: building a deck in a task with Claude Desktop on 3P

Priya uses Claude Desktop on third-party (3P), version 20.24353.0, in **Manual** mode, and her administrator has turned on Slides. The feature works in Unified Claude, which is on by default. On the home screen, a deck starts from `/slides` in the message box, and a design from `/design`, followed by a description:

```text
/slides ten slides that introduce our new onboarding process
```

Suppose that the deck is built in a task.

1. **Creation.** Claude asks before it creates the deck, and Priya approves.
2. **First save.** Claude asks again before the task first saves the deck. These two approvals apply in tasks from version 19.56994.0.
3. **Small changes.** With the first save done, Claude can make small changes without asking.
4. **A later save of files.** From 20.24353.0, Claude also asks each further time that it saves files to the deck. Priya picks **Allow for this task**, an option available since 20.3155.0 on approvals to create, save or upload. Within certain limits, Claude stops asking in this task for that kind of change to any of her designs and decks.
5. **A font upload.** Claude asks, because uploading an image or a font is a different kind of change. It would also ask before adding a file directly from her folders, unless her choice covers that file.

Afterward, the deck appears under **Artifacts** in the sidebar with her other designs and decks. She opens it and clicks **Export**. For a variant, she clicks its name and then **Duplicate**, and she removes an old draft by right-clicking it in the list and clicking **Delete**.